Google Cloud access is all sorted for Dana, who maintains a Claude-based menu translator for a restaurant chain. She wants the app's data in Claude encrypted with her company's own key, and she wonders whether anything has to happen on Anthropic's side first.

Three things do. The feature she is after is customer-managed encryption keys (CMEK) with Google Cloud KMS, in which she creates a key in Google Cloud and lets Anthropic use it. Before that setup can begin, her Anthropic organization has to meet these conditions:

* CMEK is turned on for the organization.
* The Compliance API is on.
* Anthropic has approved the organization for Access Transparency.

The third condition is an approval that Anthropic gives, so Dana should confirm it along with the two features before she spends time on key rings and permissions in Google Cloud.